Suppose Claude in Claude Tag reports that a connected service is out of its reach. The admin needs to verify that the channel actually has the connector: under **Claude's access**, the **Channels** tab leads to the channel's page, whose **Claude's access** table should list it. A retest then belongs in a new thread. Ahead of both steps come the checks found at the top of the Troubleshoot Claude Tag setup page.